**Controlling where fetchable URLs come from**

By default, a Managed Agents agent's `web_fetch` tool may fetch URLs contributed by every source. Narrowing that set by where a URL came from, for instance excluding those found in custom tools' results, is the job of the optional `url_sources` object on the `web_fetch` override. Leaving the object out keeps all sources allowed. The override goes in `agent_toolset_20260401`'s `configs` when calling `POST /v1/agents` in the Claude API, a beta that needs `managed-agents-2026-04-01` in `anthropic-beta`.

```json
{
  "type": "agent_toolset_20260401",
  "configs": [
    {"name": "web_fetch", "url_sources": {"client_tool_results": {"type": "none"}}}
  ]
}
```